Diego, a platform engineer, refreshed all the Claude Code plugins from his team's marketplace in one go, and one of them stayed on its old version. He suspects that something broke.

He had used **Update marketplace** on the **Marketplaces** tab in `/plugin`, which updates the plugins installed from one marketplace and reports any it left behind. Two kinds of plugin are not updated by that option: a plugin with a `command` source, and a plugin whose marketplace entry sets a `headersHelper` command. Diego's leftover plugin has a `command` source, so skipping it is the expected behavior.

He updates it individually, either by opening its view on the **Installed** tab in `/plugin` and selecting **Update now**, or from his shell, filling in the two names:

```bash
claude plugin update <plugin>@<marketplace>
```